Moving from the Claude Code and Cowork (local mode) HIPAA configuration to the unified HIPAA configuration, an organization setting on Claude Enterprise plans, turns off at most four settings, and only those that are currently on. Network egress turns off unless an Owner accepted its terms, and its domain list is kept. The built-in GitHub integration turns off even if an Owner accepted its terms. "Always allow" for connector tools that make changes turns off. Connectors whose terms no Owner has accepted also turn off, and their tool permissions change to Blocked.